**Turning the Artifact tool off despite a managed setting**

On Claude Code v2.1.242 or later, any settings scope can switch off the Artifact tool, including when your organization's managed settings have it enabled. The off value wins, and no other setting re-enables the tool against it. If the tool is missing although the managed value is `true`, search your user, project and local settings for either of two entries: `enableArtifact: false` or `disableArtifact: true`.

```json
{
  "disableArtifact": true
}
```